More than 350,000 Claude conversations, more than 65,000 projects and more than 172,000 files came from just 700 users within a deployment's first year. The projects and files spanned the organization, covering work from investment analysis to HR support. Anthropic's financial services guide to building autonomous AI agents gives these figures for Norwegian Bank Investment Management (NBIM), the manager of Norway's sovereign wealth fund.